An Owner who pairs a Slack workspace with Claude Tag, makes choices on the launch step, and then leaves the page keeps the pairing and loses those choices. Claude also doesn't answer mentions in that workspace yet. Saving the choices and switching Claude on both take one click, after which **You're set** appears along with a **Done** button leading to the Claude Tag admin page. That click is on **Launch Claude Tag**.